Half a point comes off for every slow reply in a developer's test of a Claude-powered spreadsheet formula helper. When the overall score drops after a prompt rewrite, nobody can say whether the formulas got worse or merely took longer to arrive.

The build-eval workflow for Claude-powered apps keeps those questions apart. Side-channel metrics are measurements taken beside answer quality, such as seconds per turn, cost per call and output tokens. The ones the app owner picked are recorded on every case, whatever method grades quality, be it a programmatic check, a pairwise judge or a rubric. They appear as separate columns next to the quality score and are never folded into it. The developer removes the speed penalty, lets the quality score describe the formulas alone, and reads time, cost and tokens in their own columns.